`/feature-dev`, the command of the Feature Development Plugin in anthropics/claude-plugins-official, instructs Claude to identify all ambiguities, edge cases and underspecified behaviors in a feature request and to ask about them. Its wording is "Ask specific, concrete questions rather than making assumptions." The timing is also fixed: questions come early, after Claude has understood the codebase and before it designs the architecture. Claude is told to wait for the user's answers before proceeding with implementation.